Searching the SDK for a class with `Beta` in front of `BatchCreateParams` is how a developer at a ski-resort operator spends the first part of the morning. The goal is to run the bulk trail-description job, written in Java, with a beta feature switched on.

The search targets the wrong name. With the Message Batches API (asynchronous processing of Messages API requests), the Claude Java SDK's beta path is `client.beta().messages().batches()`, and its params classes carry no prefix. They are still called `BatchCreateParams` and `BatchResultsParams`. What sets them apart is the package, `com.anthropic.models.beta.messages.batches`:

```java
import com.anthropic.models.beta.messages.batches.BatchCreateParams;
import com.anthropic.models.beta.messages.batches.BatchResultsParams;
```

The prefix shows up on the other side, in the result classes: `BetaMessageBatch` and `BetaMessageBatchIndividualResponse`. So the trail job changes its imports for the params and renames only the types that receive results. The beta itself is named with `.addBeta(...)` on the outer `BatchCreateParams` builder.